**Q: I have a pile of vendor bills and can't pay them all this week. How does the ap-processor skill in Anthropic's Small Business plugin decide which ones come first?**

It orders bills into a proposed payment run, meaning the batch of bills it suggests paying, in four tiers:

1. **Already late.** Anything past due leads, with a note of how late it is and any relationship risk.
2. **Early-pay discount worth taking.** These bills are shown with the discount's dollar value.
3. **Due within the run window.** That window is normally the next 7 to 14 days.
4. **Everything else.** These bills are held.

The result is only a proposal. It still needs the owner's approval, and the owner executes the payment in their bank or ledger.